An Enterprise Frontier Safeguards (EFS) plan is drawn up ahead of any setup work on Claude Platform, since certain choices in this beta are irreversible. It settles which workspaces will use EFS and how protected health information (PHI) is kept out. It also records which steps can be undone and what side effects each has, where the storage bucket will be located and what it will cost, and which team members take part.